# Welcome note for a new reviewer: your first Safety Case on Claude Platform

You will soon handle a Safety Case, which is a case from Anthropic that lists flagged messages for our team to look into. We work on it through the Safety Cases API, which is in beta and belongs to the Compliance API.

Look at the Safety Case's `created_at` first. The clock runs for 7 calendar days from that timestamp, so weekends count, and what we send within that window is one request reporting our findings.

Reading comes next. You will use an access token with the `flagged_messages:read` scope, and it has two limits. It opens only messages that one of our Safety Cases lists. It also returns a 404 error for any message that was sent with a user profile. For such a message, check the workspace's Case bucket: Anthropic writes the message's Transcript file there, provided that the workspace has a Case bucket.

Finish all of that reading before you answer. Responding closes the Safety Case, and nobody can edit the answer afterward.

The answer itself goes out with the Python SDK and a Console Admin API key stored in `ANTHROPIC_ADMIN_KEY`:

```python
import os
import anthropic

client = anthropic.Anthropic(api_key=os.environ["ANTHROPIC_ADMIN_KEY"])

case = client.beta.compliance.review.cases.respond(
    "rvc_01Hq3Zt8KpWv5NcR2yLbXs7D",
    determination="violation",
    policy_categories=["cyber"],
)

print(case.status.type)
```

The Safety Case ID is the first argument, passed by position. When the call returns 200, you get back the closed Safety Case, and its `status.reason.type` is `responded`. That value is your confirmation that Anthropic received the response.